**Q: When the legal research tool comes up empty, the dpa-review skill has Claude fall back on web search by itself, right?**

It says the opposite. Under the "no silent supplement" rule in the dpa-review skill, from the privacy-legal plugin in Anthropic's claude-for-legal repository, Claude is to report what was found and stop if the configured legal research tool returns few or no results for a regulatory floor such as a breach window, transfer-mechanism requirement or subprocessor-change rule. It must not fill the gap from web search or model knowledge without asking. The lawyer is offered four options: broaden the query, try a different research tool, search the web with results tagged `[web search — verify]`, or flag as unverified and stop. A lawyer decides whether to accept lower-confidence sources.